**Cutting an overgrown SKILL.md: how do I decide what goes?**

*My habit has always been to spell out every concept in case the model misses it. The Agent Skill I wrote for Claude is now huge.*

Reverse the starting assumption. When authoring an Agent Skill, the default is that Claude is already very smart, so the Skill should add only context Claude doesn't already have. Go through `SKILL.md`, the Skill's main file, and challenge each piece of information with three questions:

1. Does Claude really need this explanation?
2. Can I assume Claude has this information?
3. Does this paragraph justify its token cost?

A passage that teaches a general concept Claude can be assumed to know is a candidate for deletion. Context that Claude lacks is what stays.